How thoroughly Claude's Code Review examines code is decided repository by repository, according to Anthropic's Claude changelog. An Owner can pick Quick for a lighter pass, Standard for the default balance of depth, speed and cost, or Deep for the most thorough pass. That per-repository selection is made in Code Review admin settings, through the menu labeled Review level.